**Q: I thought `offline_access` was the only SMART scope that gets you a refresh token. Did I miss one?**

You did: `online_access` returns one too. In SMART on FHIR, the OAuth 2.0-based authorization framework for FHIR APIs, both scopes put a `refresh_token` in the token response. The `smart-auth.md` reference in the `fhir-developer` skill of Anthropic's Claude for Healthcare plugin separates them by the kind of token that they provide. With `offline_access`, the refresh token is persistent. With `online_access`, the refresh token is session-bound.

The field name in the response is `refresh_token` in both cases. Request `offline_access` when you want the persistent token and `online_access` when a token tied to the session is what you need.